**Claude installed on Windows, but Cowork won't start**

A successful install of Claude Desktop for Windows doesn't guarantee that the Windows Virtual Machine Platform services exist. Two commands show their state:

```powershell
Get-WindowsOptionalFeature -Online -FeatureName VirtualMachinePlatform
Get-Service vmcompute, hns
```

A disabled feature or absent services call for enabling it again:

```powershell
Enable-WindowsOptionalFeature -Online -FeatureName VirtualMachinePlatform -All
```

Finish with the Restart option, since powering off and on under Fast Startup may not initialize those services. Cowork reports the unregistered stack with a message such as "Missing HCS services: HNS, vmcompute, vfpext."